**The `transform` option of `jsonSchemaOutputFormat`**

`jsonSchemaOutputFormat(schema, options?)` in the Anthropic TypeScript SDK builds a JSON schema output format, used for Claude's structured outputs, from a raw JSON schema. Its second argument accepts `transform?: boolean`, which decides whether the schema is transformed for Claude compatibility. The default is `true`, so a call with no options transforms the schema.

```ts
import { jsonSchemaOutputFormat } from '@anthropic-ai/sdk/helpers/json-schema';

const transformed = jsonSchemaOutputFormat(schema); // transform defaults to true
const untransformed = jsonSchemaOutputFormat(schema, { transform: false });
```